A newly hired head of privacy inherits a colleague's setup and tries the weekly check for places where practice has wandered from policy. It doesn't work. He also has a proposed new practice from the marketing team that he wants to ask about today.

The `policy-monitor` skill in the `privacy-legal` plugin, from Anthropic's claude-for-legal repository, has two modes with different requirements. The sweep crawls outputs for practice drift, and it works only when an outputs folder has been configured. That folder is set during setup, which can be re-run:

```
/privacy-legal:cold-start-interview
```

Direct-query mode, which takes a question about a proposed new practice, works without the folder. He can therefore ask about marketing's proposal right away through the same command and configure the folder afterward for the sweep:

```
/privacy-legal:policy-monitor
```